# How the assistant-ui × Claude Managed Agents quickstart is built

The assistant-ui × Claude Managed Agents quickstart lives at `managed-agents/assistant-ui` in the GitHub repository anthropics/claude-quickstarts. It is a chat app written in Next.js. The assistant-ui library draws the entire interface, and the work is done by a spreadsheet analyst agent that runs in a Managed Agents session, with one session for each conversation. The app keeps no database. The sidebar is simply the list of sessions.

A session produces a log of events, while assistant-ui displays messages. The file `lib/managed-agents/reducer.ts` bridges the two. It is a reducer, a function that folds a sequence of events into one result, and here the result is the set of messages that assistant-ui renders for the session.

The project's CLAUDE.md requires the reducer to stay pure, which it defines as no fetch, no React and no clocks. It gives two reasons. Purity keeps the reducer testable, and it keeps replay identical to live, so a conversation rebuilt from its event log looks the same as it did while the events were streaming in.

The session id also governs access on the server side. Each route under `app/api/sessions/[id]/` has to pass its id through `ownedSession()`, defined in `lib/owned-session.ts`, before it touches the API. File downloads carry a second check, that the requested file belongs to that session. CLAUDE.md forbids adding a file route that has no session.